Avoiding an underpayment penalty is the aim of a short rule built on the prior year's tax: payments made across 2025 should total 100% of 2024 tax or more, with the threshold rising to 110% when 2024 adjusted gross income (AGI) exceeded USD 150,000. The user is told, "Ask your accountant for that figure." This guidance is the safe harbor note in the quarterly estimate example of tax-season-organizer, a skill in Anthropic's Small Business plugin.